**Starting a Managed Agents session**

To start a session in Claude Managed Agents, a developer must supply two things: which agent to run, and which environment provides the container configuration. The first goes in the `agent` body parameter. The second goes in `environment_id`, whose value has a minimum length of 1 and a maximum length of 128 characters. Neither one is optional. The beta Claude API endpoint that takes them is Create Session, called as `POST /v1/sessions`.

```json
{"environment_id": "ENVIRONMENT_ID", "agent": "AGENT_ID"}
```

Both IDs above are placeholders.